**Q: I'd like Claude Fable 5.1 to be able to open files in my project, but I've never described a tool to a model. What fields does the definition need?**

Give it three: `name`, `description` and `input_schema`. The name identifies the tool, the description says what it does, and the schema lists the arguments. Here is a file reader written for the Anthropic Python SDK:

```python
tools = [
    {
        "name": "read_file",
        "description": "Read a UTF-8 text file from the working directory.",
        "input_schema": {
            "type": "object",
            "properties": {"path": {"type": "string"}},
            "required": ["path"],
        },
    }
]
```

This schema declares one required string argument, `path`. Pass the list as `tools=tools` in your request. Your own code does the reading when a `tool_use` block arrives and returns the contents in a `tool_result` block.